**Q: My MCP client stops paging whenever `nextCursor` is falsy, so missing, null or an empty string. An empty string obviously means "done", doesn't it?**

It doesn't, and that check is a bug. In the Model Context Protocol (MCP), an empty string is a valid cursor and MUST NOT be treated as the end of results. Clients must not make any determination based on a cursor's value other than whether a non-null value was provided. If a list response contains `"nextCursor": ""`, send the next request with `"cursor": ""` in `params`. Replace the falsy test with one that asks only whether a non-null `nextCursor` is present. A missing `nextCursor` is what clients SHOULD treat as the end.